**Q: I spotted what looked like a typo in the Claude Cookbook's scheduled repository reviewer: the Read rule came out with two slashes at the front. I removed one, and now the agent can't read anything. What happened?**

That double slash is deliberate, so put it back. The reviewer, written with the Claude Agent SDK for Python, scopes its Read grant like this:

```python
allowed_tools=[f"Read(/{repo}/**)", "Glob", "Grep"],
permission_mode="dontAsk",
```

Because `repo` is an absolute path that already begins with `/`, the rendered rule starts with `//`, which anchors it at the filesystem root. A rule with a single leading slash anchors at the settings source instead, and here it matches nothing. `allowed_tools` lists the calls that run without a permission prompt, and `dontAsk` denies whatever is not pre-approved, so every read is denied.